An automation script for Claude Enterprise might aim to apply one default cap to everyone in a group, everyone in a seat tier, or the entire organization. None of those defaults can be written through the Spend Limits API. An administrator configures them in claude.ai Organization settings instead. What the script can do, given an Enterprise Admin API key with `write:spend_limits`, is set a limit for an individual member, which is called a per-user override.